A lecturer reads one of the follow-up questions generated late in a proof attempt. It restates an earlier lemma at length but never states the original problem, and he suspects a mistake.

Both features are intended. In the `siege` skill of the math-proof Claude Code plugin, the judge sub-agent may write extra queries as `DIR/extra_q{k}.md` files in the run directory during the draft and refine steps. The engine, meaning the worker that answers such a query, sees only that file followed by the problem statement. The query must therefore be self-contained. The briefs tell the judge to include inline whatever the query builds on, which explains the restated lemma. They also tell it not to copy the problem into the file, since the problem statement follows the file when the engine receives it.